A metric reading "n/a" in a business snapshot means the tool behind it returned nothing, and the appendix carries a note about it. Each section of the snapshot also has a traffic-light status of red, yellow or green, decided by cutoffs kept in the file `reference/thresholds.md`. Both conventions are set by business-pulse, the skill in Anthropic's small-business plugin that produces a one-page brief for business owners.